A solo developer runs an agent that drafts invoices for freelancers. His only tests are one-question, one-answer checks, yet users keep reporting mistakes that the checks never caught. He wants to know what to test and where test cases should come from.

Anthropic's on-demand webinar "Evals for AI Agents: How Product Builders Get the Most Out of Every New Model" lists three things that viewers will learn. The first is why single-turn evals, meaning evaluations of one exchange like his, miss most of what goes wrong in an AI agent, and what to measure instead. The second is how to build a first eval set from real production failures, which for him would be the mistakes his users reported. The third is how to decide quickly whether a new model release is worth adopting for a product. Preston Tuggle and Jimmy Chan of Anthropic's Applied AI team are the featured speakers.